**Following an MCP server's requests for input in Claude Code**

When an MCP server shows you a form in Claude Code and about six seconds pass with no typing, the notification type is `elicitation_dialog`. If the server instead wants you to open a URL in a browser, the same six-second wait leads to `elicitation_url_dialog`. Once the server says a URL-mode elicitation has finished, `elicitation_complete` fires. The moment an answer goes back to the server is covered by `elicitation_response`. Each name works as the `matcher` of a `Notification` hook, a shell command that Claude Code runs for that notification type.